# Sorting errors for a retry policy on served-version changes

In the Claude Enterprise Plugins API, the served version is the version of a plugin that members receive. `POST /v1/organizations/plugins/{plugin_id}` (scope `write:plugins`) moves an organization-owned plugin to an earlier version, or to a newer one that was stored without being served. A success reaches members before the response returns, creates no version, and pins the plugin; neither the API nor claude.ai can remove that pin. A client that wraps this call should sort failures into three groups.

**Fix the request.** A `400` follows when `served_version_id` is absent or `null`, when the body carries another field, or when the value is `latest` or lacks the `pluginver_` prefix. The correct body is exactly `{"served_version_id": "pluginver_..."}`. A `404` means the ID is not a version of this plugin, so take it from the plugin's versions list. A member-owned plugin yields `403`.

**Look at the version.** With content scanning on, `409 scan_pending` and `400 scan_failed` reject a version that members cannot be served. `409 skill_name_taken` arises for a plugin in the library marketplace when the version has a skill whose name an organization skill now uses. Pick a different version, upload one with the skill renamed, or remove the organization skill in claude.ai.

**Send it again.** A `409` with no `error_code` signals that an upload to the plugin or another served-version change is still running, so retry shortly. Any `5xx` can be retried with backoff up to a limit you choose, because the request is safe to repeat. A `503` is usually temporary, for example an unavailable scan result; if it persists, choose another version or contact support.

After a `5xx` the change might have been applied. Before stopping, read `served_version_id` from `GET /v1/organizations/plugins/{plugin_id}` (scope `read:plugins`).